Leaving out beta names is not enough to finish a Claude Skills API migration if the installed SDK is old. A Ruby project below 1.67.0 or a C# project below 12.44.0 still transmits `skills-2025-10-02` through the beta namespace. The equivalent thresholds are Python 1.2.0, TypeScript 0.122.0, Go 1.68.0, Java 2.59.0, and PHP 0.45.0. Only at or above those releases does the header go away, which makes them the minimum for migrated code that goes on calling `client.beta.skills` (`client.Beta.Skills` in C# and Go).